**How to run an observation session on an Agent Skill**

Use this procedure when refining an Agent Skill, a `SKILL.md` file with bundled references and scripts that Claude consults on Claude Platform. Its purpose is to base each edit on observed use instead of assumptions.

1. **Assign real tasks.** Give a Claude instance that has the Skill loaded actual work, and note how it moves through the files.

2. **Sort the notes under four headings:** unexpected exploration paths, missed connections, overreliance on certain sections, and ignored content.

3. **Compare the reading order with the intended one.** A sequence you did not anticipate hints that the structure is less intuitive than you believed.

4. **List the references that went unfollowed.** When Claude skips a pointer to an important file, try making the link more explicit or more prominent.

5. **Inspect the path in every reference.** A link written as `reference\guide.md` causes errors on Unix systems. Change it to `reference/guide.md`, and change `scripts\helper.py` to `scripts/helper.py`. Forward slashes work across all platforms, so they apply even when you author on Windows.

6. **Check the verb beside each script.** The instructions should leave no doubt about which action is wanted:

```markdown
Run `analyze_form.py` to extract fields

See `analyze_form.py` for the field extraction algorithm
```

The first line requests execution, the usual choice and the preferred one for most utility scripts because it is more reliable and efficient. The second treats the script as reading material, which fits complex logic.

7. **Apply the edits and observe again** on similar requests.